**Q: Here's an odd one. Claude clearly tries to use my local server's tools in Claude Desktop, but the calls just fail and I get no explanation. Where do I even start?**

Tool calls to a local Model Context Protocol (MCP) server that fail silently call for three steps in Claude Desktop:

1. Check Claude's logs for errors. They are in `~/Library/Logs/Claude` on macOS, `%APPDATA%\Claude\logs` on Windows and `~/.config/Claude/logs` on Linux. The file `mcp-server-SERVERNAME.log` has your server's stderr output.
2. Verify that the server builds and runs without errors.
3. Try restarting Claude Desktop.

If none of these resolves it, the MCP debugging guide offers better debugging tools and more detailed guidance.